**Short pays in the ap-processor skill**

The ap-processor skill in Anthropic's Small Business plugin covers the short pay, a case where the owner wants to pay only part of a bill. Claude is told to record the amount being paid and the amount held. It then drafts a note to the vendor explaining the short pay, citing the invoice number and the specific line, and it reads the shared voice profile before writing:

```
../../../shared/voice-profile.md
```

The note is held for approval.